**Handover note for the next on-call engineer: our Managed Agents cluster on GKE**

You are inheriting a Google Kubernetes Engine (GKE) cluster that runs Claude Managed Agents (beta) sessions through version 0.1.2 of `cma-sandboxes`, Anthropic's Helm chart. It was installed from `oci://us-docker.pkg.dev/anthropic-public-registry/sandboxes/charts/cma-sandboxes` as release `cma` in namespace `cma`. A component called the dispatcher starts one pod per session.

**Normal behavior that can look like a fault**

- Pods stop. A session that is idle for 30 minutes, the default of `sandbox.idleTimeout`, loses its pod but keeps its `/workspace` volume until the session ends. The next message starts a pod on that volume, because every message in a session goes to that session's sandbox.
- No spare pods appear. Other cluster types keep two ready (`sandbox.warmPoolSize`), but GKE has no warm pool.
- Custom tools aren't supported in these pods, which run the `ant` CLI worker. Memory stores are supported with the default sync settings.

**The date to watch**

The chart needs GKE 1.35, or 1.36.3-gke.1767000 or a later 1.36 version. Sandboxes can fail after an automatic move to the next minor version, so a maintenance exclusion blocks minor upgrades. It can't outlast the end of support for our minor version. Upgrade the cluster by hand before it expires, following "Upgrading a GKE cluster" in the chart's install guide on GitHub.

**The command to avoid**

Running `helm uninstall` by itself removes the network policies and leaves the sandboxes running without them. The dispatcher must be stopped and the sandboxes deleted first, in the order that the guide gives under Removal. After any fresh install, run the guide's preflight check.